`validate_fact` in `commerce_common/memory.py` checks every memory fact in the anthropics/commerce-agents reference agents, on both write paths: `save_memory` and post-turn extraction. It requires a key of at most 64 characters, a value of at most 200, and one of the three `MemoryCategory` values. The fact must also pass the `MemoryWriteFilter`, which refuses identifier-shaped values by default. `memory_blocked_patterns` adds patterns to that filter, and a filter with `checks` replaces it (`MemoryRuntime.build`).